An associate has been handed a template with an empty slide for past deals and another for rival companies. She is unsure which data each one needs and which column headers to put on the tables.

The pitch-deck skill in Anthropic's anthropics/financial-services repository, which populates investment banking PowerPoint templates, keeps this guidance in a reference file, `reference/slide-templates.md`. The file gives detailed data requirements, formatting principles and example column headers for each common slide type. It covers five:

- Market Definition
- Market Sizing/TAM
- Competitive Landscape
- Financial Summary
- Transaction Comparables

Her slide of past deals matches Transaction Comparables, and the slide of rivals matches Competitive Landscape. The skill describes the file's purpose as content mapping guidance for common slide types. It tells Claude to read this file, along with its three other reference files, at the start of the task before beginning any work, without waiting for issues to arise.